The cart and order services at a camera store belong to another team, which cannot offer access until next quarter. A developer who wants to trial a shopping assistant now has only the catalog to work with and wonders whether the trial must wait.

It can start now. In Claude for commerce, the open-source blueprint for shopping and merchant agents, the shopping agent connects to the store through one backend interface spanning catalog, cart, preferences, order, policy and fulfillment services. A pilot does not have to implement all of it. Search and product details are enough, and the rest can be stubbed.

So the developer writes real implementations for searching the camera catalog and fetching a product's details, and leaves placeholders for the remaining methods. When the other team grants access, the repository's backend guide walks through checkout hand-off and identity and credentials.